**How Claude Desktop runs the status line program**

The status line program, which prints the organization text above the message box in Claude Desktop on third-party (3P), is started with no arguments and no window. It runs as the user who runs Claude Desktop. The program has a time limit of 10 seconds, after which Claude Desktop stops it along with anything it started.